Not every migration task involves a request parameter. After IDs, tool versions, and stop reasons are updated for Claude Haiku 5.5, the wording of prompts written for Claude Haiku 3 or Claude Haiku 3.5 is still the old wording. It was aimed at models from before Claude 4, and from Claude 4 onward the models are more direct, more concise, and in need of explicit instruction. That difference is why a prompt review is on the list for these two starting models.